With a dozen reps and little time to listen to recordings, a sales manager at a construction software company can't tell each person what to fix in first conversations with prospects. Anthropic's business development team uses a call coach skill in Claude for its discovery calls, rep John Albert wrote on August 7, 2026. The skill evaluates Gong transcripts against the team's discovery call playbook and builds a scorecard for each call, with feedback specific to that conversation. The feedback includes the top three things done well, the top three areas to improve, an explicit pass or fail score on the team's criteria, and a single highest-leverage thing to practice next. Albert described discovery calls as part of the outbound motion that the team is working to improve with Claude.